# How to support a member's import from Claude for Government Web into Claude Desktop

Claude for Government Web stopped being reachable in a browser with release 2026.11.02.1, which removed its sign-in page and saved links to chats and pointed each agency's Claude for Government address at the web portal. An import brings a member's chats and projects from Claude for Government Web into Claude Desktop. These steps help an administrator account for what the import leaves behind.

1. **Confirm the app version.** Release 2026.11.10.1 changed how oversized items are handled on Claude Desktop 4.29.0 or later. On those versions, a chat or project too large to import is left out, and the whole import no longer fails because of it.

2. **Warn the member about `.wfm` files.** Release 2026.11.05.1 changed imports to leave out uploaded files whose names end in `.wfm`, which a network filter may block. The chats and projects that held those files still import, without the files.

3. **Ask the member to look for a "Not imported:" chat.** When an item is too large, this chat tells the member to contact their administrator, so expect those requests to come to you.

4. **Check the count in the Compliance API.** The `user.web_data_export_completed` activity counts the oversized chats and projects in the field `left_out_conversations_and_projects_too_large`.

The two omissions differ in scope. An oversized chat or project is missing entirely, whereas a chat or project that held a `.wfm` upload arrives with only that file missing.